A graduate student who wanted to book a first counseling session liked to know what an add-on could do before connecting it to Claude. She asked whether it only searched or could also help her get an appointment. The Rula Connector, listed on the Claude marketplace for finding a mental health provider who takes the user's insurance, provides five tools:

- `get_provider`
- `get_provider_slots`
- `list_accepted_insurances`
- `search_providers`
- `start_booking`

The names answer her question. Alongside `search_providers` and `list_accepted_insurances`, the list includes `get_provider`, `get_provider_slots` and `start_booking`, so it reaches past searching toward scheduling. Rula notes that availability varies by location and insurance. The connector is not for emergencies: call or text 988 for emotional distress or a suicidal crisis, and call 911 for a medical emergency.